**Comparison: what changes in Cowork when Claude Desktop uses the organization's own model provider**

For a Cowork task running on your computer, Claude executes shell commands in a virtual machine (VM). Network settings control which hosts those commands reach, and a few hosts accept downloads only. An organization that deploys Claude Desktop with its own model provider gets different behavior in several places.

| Topic | Regular setup | Own model provider |
| - | - | - |
| Hosts that shell commands reach | Chosen in the Capabilities settings | Chosen by the admin's list of allowed hosts, which replaces those settings |
| Uploads to `github.com`, `registry.npmjs.org`, `registry.yarnpkg.com`, `crates.io` | Blocked, unless the setting is **Any website** or **All domains** | Not blocked by Claude Desktop |
| Connector requests | Handled outside the VM and usually sent through Anthropic's servers, which contact the service | Sent from your computer directly to each connector's service |
| `requireCoworkFullVmSandbox` managed setting | Can bring plugin server traffic under the network settings | Ignored |

The last row needs some context. Model Context Protocol (MCP) servers that a plugin adds, along with the plugin's connectors, are usually outside the VM. In some setups, such as with `requireCoworkFullVmSandbox` turned on, Claude might start them in the VM or contact them from there, in which case any host that isn't allowed is blocked.

Desktop extensions and local MCP servers run on your computer, outside the VM, over your computer's own network connection.

Hardware is one more consideration. Some computers can't run a VM at all. In a deployment with the organization's own model provider, Claude still runs Cowork tasks on those computers, but the tasks have no shell commands.